**Confirming that an MCP subscription is in place**

After issuing a `subscriptions/listen` request, a Model Context Protocol (MCP) client needs two pieces of information: whether the subscription now exists, and which of the notification types it asked for the server will actually honor. Version 2026-07-28 of the specification delivers both in a single server-sent notification. The confirmation arrives under the method name `notifications/subscriptions/acknowledged`, and the schema describes it with the interface `SubscriptionsAcknowledgedNotification`.